An event-planning app sends `fine-grained-tool-streaming-2025-05-14` as a beta header on its Claude API requests, so that invitation text from `compose_invite` shows up quickly. A new `set_guest_count` tool is also arriving unvalidated, which the developer never asked for.

The header turns on fine-grained tool streaming (tool input sent without server-side buffering or JSON validation) for tools that leave `eager_input_streaming` unset. Both tools leave it unset, so both are affected.

There are two fixes. While the header stays, an explicit `eager_input_streaming: false` on `set_guest_count` keeps buffered streaming for that tool. Alternatively, because the per-tool field replaces the header, the developer can remove the header and set `eager_input_streaming: true` on `compose_invite` alone. With the header gone, `set_guest_count` gets buffered streaming just by omitting the field.